# Test plan: awkward content in a TypeScript agent

The agent under test uses the Anthropic TypeScript SDK with `claude-opus-5-6`. It reads from a Model Context Protocol (MCP) server through a connected `mcpClient`, converts data with helpers from `@anthropic-ai/sdk/helpers/beta/mcp`, and runs tools with `anthropic.beta.messages.toolRunner()`.

**Test 1: a supported resource sent inline.** Read a text document and build message content for `anthropic.beta.messages.create()`.

```typescript
const resource = await mcpClient.readResource({ uri: "file:///path/to/doc.txt" });
const content = [
  mcpResourceToContent(resource),
  { type: "text", text: "Summarize this document" }
];
```

Expected: the resource converts and the request is sent.

**Test 2: an unsupported MIME type sent inline.** Repeat test 1 with a resource whose type the Claude API doesn't support. Expected: `mcpResourceToContent()` throws `UnsupportedMCPValueError`.

**Test 3: the same resource uploaded.** Read the resource from test 2 into `fileResource` and upload it.

```typescript
await anthropic.files.upload({ file: mcpResourceToFile(fileResource) });
```

Expected: the conversion goes through, since `mcpResourceToFile()` takes any MIME type.

**Test 4: an MCP tool that answers with a resource link.** Wrap the server's tools with `mcpTools(tools, mcpClient)` and trigger that tool. Expected: no `UnsupportedMCPValueError`. The tool result that `toolRunner()` sends to Claude carries `is_error: true`.

**Test 5: a custom screenshot tool capturing a broken page.** The model should see the picture. Expected: the tool's `run` function returns the image block and throws nothing.

```typescript
return [
  {
    type: "image",
    source: { type: "base64", data: result.screenshot, media_type: "image/png" }
  }
];
```

Fail this test if the image is placed in a `ToolError`, the exception that `run` throws to report a failure to the model. The Claude API rejects error results whose content is anything besides a string or text blocks.